An administrator who wants to see how an organization's Claude settings measure up against Anthropic's recommended security controls can find that comparison in claude.ai, under Organization settings. The comparison leaves every setting as it was, because the feature reports and makes no changes. To reach it, select the sidebar item labeled **Security posture**. The page that appears carries a different heading, **Security Center**, and it is the Security posture page.